Answers from a travel-booking agent seem to get shallower after ten turns, yet the logs show nothing unusual. The developer wants the API itself to say whether earlier reasoning was thrown away.

The Claude Messages API reports this in `input_transformations`, a top-level field of the response body that sits beside `usage`. It is the contractual report for preserved thinking, the check on models such as Claude Fable 5.2 that ties each replayed `thinking` block to the conversation that produced it. To receive the field, send the beta header:

```http
POST /v1/messages
anthropic-beta: thinking-binding-controls-2026-08-01
```

Once the header is sent, every response from a thinking-capable model includes the field. The clean logs had a simple explanation: requests lacking the header get no `input_transformations` field at all, and any drops happen silently.